A workload authorization grant in self-hosted Claude Managed Agents has credentials that a database restore can remove. A restore replaces the deployment's database with a backup. If your deployment uses these grants, read the rollback rules for grants before you start restoring. The warning concerns only deployments that use workload authorization grants.